**Q: I filled in a plugin's configuration dialog in Claude Code. Where did my answers go? Separately, who decides which marketplaces get to suggest plugins to me?**

Your answers are stored under the `pluginConfigs` setting, which holds what you entered in a plugin's configuration dialog. That key can go only in user settings (`~/.claude/settings.json`) or managed settings, not in project or local files.

Suggestions are governed by `pluginSuggestionMarketplaces`, which chooses the marketplaces that can surface plugin install suggestions in `/plugin`. Its scope is narrower: it works only in the managed settings that an organization deploys, so you can't set it from your own user file.